Where a chat message falls in its thread changes how much authority it has. A thread's conclusion rates moderate, as it is informal but real-time, while a message from the middle rates lower because it may not reflect the final position. Unfinalized draft documents rate low, and a task comment's weight is contextual, turning on who wrote it. These levels come from the authority scale in the knowledge-synthesis skill of Anthropic's enterprise-search plugin.